**My agent has a long system prompt and several tools. Where do I switch on prompt caching in `ClaudeAgentOptions` so I'm not paying full price for them on each call?**

There is no switch to find. The Claude Agent SDK caches the system prompt and the tool schemas automatically after the first call, with no configuration. That repeated opening part of the request is the prefix, and subsequent calls that share the same prefix pay a reduced input token cost for it.

The discount depends on the prefix matching, and it applies to the cached prefix only. To see caching at work, look at `.usage` on the run's `ResultMessage`, where `cache_creation_input_tokens` reports cache writes and `cache_read_input_tokens` reports cache reads.